**Q: Before I add `user_profile_id` to an `anthropic_beta_workspace`, what am I committing to?**

Quite a lot, and it's lasting. In the Anthropic Terraform provider, `user_profile_id` attaches a user profile to the workspace. From then on, every inference request through that workspace must name this user profile, and the API rejects a request that names none or names a different one. The profile can't be replaced or removed later. It also can't be deleted until every workspace that has it is archived.

One more constraint involves the workspace's customer-managed encryption key, set through `external_key_id`: a workspace and its key must have the same user profile, or both must have none.